# Switching credentials so Code Mode can start

Signing in or setting `ANTHROPIC_API_KEY` gives Claude Code a credential to use after you remove the ones that block its experimental Code Mode, where tool calls run from JavaScript that Claude writes. Check `ANTHROPIC_CUSTOM_HEADERS` for an `X-Api-Key` or `Authorization` header and delete it, drop `ANTHROPIC_AUTH_TOKEN`, and take out `apiKeyHelper`. These steps apply when `/status` or the line near the top of the session gives the reason `it doesn't work with an API key helper`.